**Running a managed agent in fast mode**

To use fast mode with Claude Managed Agents, first choose a model that offers it, such as `claude-opus-5-5`. A bare model ID string leaves no room for the setting, so the agent's `model` must be written as an object. The value `"fast"` then goes in the key named `speed`:

```json
{
  "name": "Fast agent",
  "model": {"id": "claude-opus-5-5", "speed": "fast"}
}
```